**Q: For a per-feature usage report, can I just grab every Claude span that has token counts on it and total them?**

That query overcounts. In OpenTelemetry traces of the Claude API, a single request's token usage is recorded on several of the spans that belong to that request. A request can have a client span from the Anthropic SDK, a server span from the API, and model request spans below that, and a sum across everything carrying token counts picks up the same tokens more than once.

Write the report so that each token is counted exactly one time, instead of adding up every span. Token counts are exported in both content modes, Metadata only (the default) and Full content, so the caution applies whichever mode you use.